**We've got a monorepo change that touches several packages. I was going to split it across separate Claude Code sessions, one per package. Good plan?**

Anthropic recommends the opposite. For a very large monorepo, its article "The path to an AI-native SDLC" (software development lifecycle) says that when a change crosses packages, you should plan it first and then keep the work in one Claude Code session. The same list of monorepo advice covers responsibility for the configuration that teams have in common: the shared setup should have a single owner. Anthropic's post on large codebases, which the article mentions, covers rollout and ownership.